Detecting a new or lifted restriction on an end customer's Claude Platform user profile is a matter of comparison. Save the `enforcement_status` and `enforcement_actions` values that you read, fetch them again later, and look for differences. A shortcut that skips profiles whose timestamp hasn't moved is unsafe, because a change to either enforcement field might leave the timestamp as it was. The timestamp in question is `updated_at`.